**Q: Experienced dev here, tired of clicking approve. If I let Claude Code run without prompts, is anything watching what it does? And what happens when it hits something it isn't allowed to do?**

The setting you want is Auto mode, one of the Claude Code permission modes that you cycle through with Shift + Tab. In Auto mode, Claude works without routine permission prompts while a background safety check screens most actions. The check covers most actions, not all of them.

When something is blocked, Claude usually finds a safer approach or asks you for the go-ahead. You may therefore still get an occasional question in Auto mode, even though the routine approvals are gone.